**Our company is on Claude Enterprise. If an Owner sets up a connector, does everybody share the Owner's login to that service?**

No. On Claude Team and Enterprise plans, setting up a connector (a link between Claude and an outside app such as a calendar or issue tracker) happens in two stages. An Owner first adds the connector for the organization. Each member then connects to it with their own account.

So the Owner's step makes the connector available, and you still connect for yourself afterward. Until the Owner has added it, a member who opens the connector's page sees **Request** or a note to ask an organization Owner instead of a connect button.